`span.outcome_evaluation_end.result` is set to `"interrupted"` when a client sends `user.interrupt` to a Claude Managed Agents session that has an active outcome. An outcome is the rubric-graded iterate loop that `user.define_outcome` starts. The marking does not occur while the session is paused at its budget, because the interrupt is accepted and ignored there.